**Q: A teammate says the loading and validation switches in the Claude API only exist for Anthropic's built-in tools, so our own tools can't use them. True?**

No. Every entry in a request's `tools` array accepts optional definition properties, and user-defined tools are included. There are six:

- `cache_control`: places a prompt-cache breakpoint.
- `strict`: makes tool names and inputs follow your definitions.
- `defer_loading`: loads the tool on demand through tool search.
- `allowed_callers`: restricts who can call the tool.
- `input_examples`: supplies sample input objects.
- `eager_input_streaming`: controls fine-grained input streaming.

Availability differs by tool type. For example, `eager_input_streaming` works only on user-defined tools, server tools don't take `input_examples`, and the wait tool (`wait_20261101`) accepts nothing but `cache_control`.